For her final project, a computer science student has put a video study room online. The page loads over a secure address, but when it asks her server for the value needed to join a session, the browser blocks the request and reports a cross-origin error. She wants to understand the reason before changing anything.

Her app uses the Zoom Video SDK for Web, where `client.join(topic, signature, userName, password)` takes a signature, and her backend supplies it through a signature endpoint. According to the Video SDK web reference in the Zoom plugin from anthropics/knowledge-work-plugins, a CORS error on that endpoint is caused by an HTTPS frontend calling an HTTP backend, or by the backend being on a different origin from the frontend.

So she compares the two addresses: whether the backend's begins with HTTP while the page's begins with HTTPS, and whether they share an origin.